**Pre-assigned Zoom breakout rooms do not open automatically**

Pre-assigned breakout rooms are rooms defined, with their participants, when a Zoom meeting is created through the REST API. The Zoom plugin's breakout rooms reference labels one limitation on them as critical: "There is NO API to auto-open pre-assigned breakout rooms." The host must open the rooms manually when the meeting starts.